**Getting Claude Code going again in VS Code after a stalled start**

How a user makes a second attempt depends on what was happening when the Claude Code VS Code extension gave up waiting. In the ordinary case, typing and sending a message retries. If the failure interrupted sign-in, choosing the sign-in method once more takes the place of sending a message. Both actions respond to the subprocess initialization timeout, the error raised when Claude Code doesn't report readiness within the limit.